**Non-streaming request timeout: the Anthropic Java SDK default**

The request timeout is the time limit that the Anthropic Java SDK places on a Claude API call. For non-streaming requests it is 10 minutes when the application sets nothing else. A custom value can be supplied at two levels: for one request through `RequestOptions`, or for all method calls through the `timeout` method of the client builder. Streams have a separate rule about periods with no data.